Reusing a bucket you already have isn't an option when registering Google Cloud customer-owned storage for Enterprise Frontier Safeguards (beta): Terraform will create the bucket, so the name must be fresh. Pick between 3 and 63 lowercase letters, digits and hyphens, with no hyphen at either end. Avoid a `goog` prefix and the word `google` anywhere in the name. Then pass the result, for example `acme-claude-retention`, as `bucket_name` in the Admin API request's `provider_config`.